**Interview question: "Your Claude requests all succeed. How do you know they're attributed?"**

The setting is a service that sends each end customer's user profile ID (a `uprof_` value) in the `anthropic-user-profile-id` header so that Anthropic can separate customers' traffic.

**A weak answer** points to the successful responses. A Claude API response never echoes the ID, so it can't confirm delivery. A forgotten code path may leave the ID out, or a proxy or gateway may strip the header, and the call still succeeds.

**A partial answer** counts, in the service's own logs, the end-customer requests that left without an ID. That finds omissions in the code, but it records only the sending side. What reached Anthropic stays unknown.

**A better answer** opens a request on the Logs page of the Claude Console (platform.claude.com/messages/logs), where a request to the Claude API that carried an ID displays it as **User profile**. The candidate should know the page's limits: it covers Messages API requests from the last 30 days and omits batch, Claude Code, Claude Agent SDK and Claude Managed Agents requests.

**A strong answer** measures the received side in aggregate with a usage report, which is available on the Claude API and on Claude Models on Google Cloud (Anthropic managed). The call to the usage endpoint uses `group_by[]=user_profile_id` and `limit=1000`, omits `time_bucket_width`, and spans a short, recent range such as one day. The endpoint belongs to the Usage and Cost Analytics API, a beta with its own beta header and credentials.

**Follow-up: how do you read the report?** Each profile with usage has a row, and one additional row has `user_profile_id` equal to `null` for usage that named no profile. Fetch every page first. Then set the `null` row's `requests` against the sum over all rows.